The capability limits of Claude Opus 4.7 cover size and modality. Its context window holds 1M tokens. Its maximum output is 128K tokens, a figure that applies to the synchronous Messages API. The model accepts two kinds of input, text and images, and it returns one kind of output, which is text. An image can therefore go into a Claude Opus 4.7 request, but the response is written text.